**I'm new to this and mostly do the early sizing-up of a matter. What can the Epiq Discover tools for Claude do with projects, files and searching?**

The Epiq Discover tools in the Claude marketplace cover several areas of the eDiscovery platform that fit that work. For projects, they can list them, create them and give an overview. For files in Data Hub, they can browse, manage and delete. Search is available both ad hoc and through saved searches. They also cover reports, Early Data Assessment, and email-domain analysis and flagging. Two of these actions use tools classed as destructive: `create_project` and `delete_file` both require human approval.